Daniel Fridman, Performance Lead at Papaya, described his experience as a customer of Sett, the maker of AI-powered playable ads, in Anthropic's case study. Speaking of Sett, he said: "It helped us test bold ideas, adapt to new trends, and stay ahead of the game. What used to take weeks or even months now takes days."